The first 3 interview results cost nothing for a user of Qode's AI interviewer. For a given participant, a result reports completion of the interview and provides a summary of the answers against fields that the host picked. The free allowance of 3 is stated in the Claude marketplace listing for the plugin, Tracy AI Interviewer.